Logs at a car rental chain show gaps: turns one and three of an agent's chat with Claude reached the screening server, while turn two never did. The developer had limited inspection to a quarter of traffic during bring-up.

That pattern is expected from Inference hooks, which gate a Claude Enterprise organization's requests on its AI security server's verdict. **Requests inspected (%)**, found under **Rollout**, accepts 0 to 100, where 0 turns inspection off and 100 inspects everything. Each request rolls once for its whole conversation turn, so at 25 a single conversation may be inspected on some turns only.

Requests and files outside the sample proceed with no inspection. Setting failure handling to **Block the request** doesn't change that. For full coverage, the developer raises the value to 100.